`CMA_MAIL_PASSWORD` looked right to the developer who typed it into `.env` for a ski resort's lift-maintenance agents, yet her test message never went out. She had guessed the name, and the guess is one underscore short.

On a self-hosted Claude Managed Agents server, each email setting has an environment variable in uppercase that begins with `CMA_` and uses two underscores in place of the dot. `mail.password` therefore becomes `CMA_MAIL__PASSWORD`. The other six are `CMA_MAIL__HOST`, `CMA_MAIL__PORT`, `CMA_MAIL__FROM`, `CMA_MAIL__RECIPIENTS`, `CMA_MAIL__USERNAME` and `CMA_CONSOLE__URL`, the last standing for `console.url`.

Her stack runs on Docker Compose, so the corrected line in `.env` puts the value in single quotes:

```text
CMA_MAIL__PASSWORD='your-password'
```

On Docker Compose and Kubernetes, the password is the one value to set this way. Every other email setting belongs in the settings file.